**`serve_with_lifecycle` with `ClientLifecycleMode::Auto`**

`serve_with_lifecycle` is the `rmcp` 3.4 method that the Rust tutorial client for the Model Context Protocol (MCP) calls on its `ClientConfig` to open a session over the server's child `process`. With `ClientLifecycleMode::Auto`, it probes `server/discover` for protocol version 2026-07-28 and falls back to the 2025-11-25 `initialize` handshake. The Python and TypeScript tutorial clients negotiate in the same way.

```rust
let session = config
    .serve_with_lifecycle(
        process,
        ClientLifecycleMode::Auto {
            preferred_versions: vec![ProtocolVersion::V_2026_07_28],
            legacy_version: Some(ProtocolVersion::V_2025_11_25),
        },
    )
    .await?;
```